**Q: My backend reads `X-Forwarded-For` from incoming requests. Will the Claude Tag gateway sample pass the agent's value through?**

It will not. The sample (anthropics/claude-tag-wif-gateway-sample) forwards request headers on an allowlist of three: `Accept`, `Accept-Language` and `Content-Type`. Caller-supplied trust context such as `X-Forwarded-For`, `X-Real-IP` and `Forwarded` is left behind. Those headers would otherwise arrive on the gateway's credentialed connection, and an authorized agent could use them to spoof its network identity to your services.

The `Authorization` header is handled separately. The gateway replaces it with the downstream credential, so the Claude Tag identity token that the request arrived with never reaches your downstream services.